Among the commands in the Windsor.ai for Web Analytics plugin for Claude are these two:

```
/find-traffic-drop
/page-speed-check
```

The `/find-traffic-drop` command finds the channel, source or landing page behind a drop in sessions or organic clicks. The `/page-speed-check` command gives Core Web Vitals and the performance score for the site's top landing pages, taken from PageSpeed Insights.